**User profiles on cloud platforms**

User profiles, which attribute requests to Claude to individual end customers, are set up differently depending on the cloud platform through which you use Claude. The platform decides three things: which organization holds the user profiles, what you must link to that organization first, and where each request carries a user profile's ID. On Amazon Bedrock, for example, you link each AWS account that sends IDs, and the ID travels in the request body.